**Beta tool runner: mid-run changes to `system` or `tools`**

The beta tool runner uses a message thread (beta, a conversation kept on the server) by default in SDK releases with the thread helper, on platforms that support threads. A thread fixes `system` and `tools` for all turns, so code that alters them mid-run needs either a new runner, which means a new thread, or a runner created with the thread off:

```python
tool_runner(..., thread=False)
```

Carrying the conversation into a new runner invalidates its `thinking` and `redacted_thinking` blocks on Claude Fable 5.2 and 5.1, Claude Mythos 5.2 and 5.1, Claude Opus 5.6 and 5.5, Claude Sonnet 5.6 and 5.5, and Claude Haiku 5.5. Omit them to avoid a possible 400.